Reviewing a multiagent session for a travel-booking service, an engineer wants to know which subagent received each approval and each tool result. He keeps a homemade lookup table for this, and he treats records with no thread id as corrupt.

The Claude API's Managed Agents sessions (beta) already record the routing. On `user.tool_confirmation` events (approving or denying a pending tool execution) and `user.custom_tool_result` events (the client's result for a custom tool), the server sets `session_thread_id` to the subagent thread the event was routed to. When the event was routed to the primary thread, the field is omitted, so a missing value is normal and points to the primary thread.

He can fetch both types from the List Events endpoint and group them by that field:

```
GET /v1/sessions/{session_id}/events?types[]=user.tool_confirmation&types[]=user.custom_tool_result
```